**When I ask Claude to make a skill out of a request, do I just give it a name?**

You can say much more than the name. A skill is a saved set of instructions for one task, and your message can spell out its inputs, source files, handling of gaps, citations and assumptions, and forbidden actions. The example message in Claude Academy's HR tutorial covers all of these:

```
Turn this request into a skill called first-week-plan. It should ask for the new hire’s name, role, location, and start date, build the plan from our onboarding template, the hiring manager’s notes, and the leave addendum for that location, mark anything still to confirm, cite the files it used, and list assumptions at the end. It should not send invitations or messages.
```

Send it in the chat that holds the original request.